`items` is the read-only list returned by the `anthropic_rbac_role_permissions` data source in the Anthropic Terraform provider, currently a public beta. Every entry has two attributes. `action` is a string naming the action the permission grants on the resource, and `resource` is an object describing what the permission applies to. The set of possible `action` values depends on the kind of resource.

```hcl
data.anthropic_rbac_role_permissions.example.items
```